Slides that follow a user's brand guidelines can be generated by describing what is needed. A person who has to prepare a team presentation, for example, explains the slides they want, and Claude produces ones that fit the brand guidelines. Anthropic offers this describe-and-generate way of working in Claude for PowerPoint (also called Claude in PowerPoint), which is used from inside PowerPoint itself.